**`remoteFileDownloads` in the in-app configuration window**

`remoteFileDownloads` shows up in Claude Desktop's in-app configuration window under **Code surface**. Two conditions apply: the app must be version 5.11492.0 or later, and Code must be enabled. The key determines which files can be downloaded from an SSH host or a WSL Code session, with the values `limited`, `all`, and `none`. The user is able to change the value in this window, so a limit placed there isn't locked.